The Canvas API and the Raw Data Pipe are the two rendering approaches of the Zoom Video SDK for Windows. The Windows reference of the partner-built Zoom plugin (anthropics/knowledge-work-plugins) labels the first "Recommended" and assigns it to standard apps and best quality. It labels the second "Advanced" and assigns it to custom processing, effects and recording. Each has its own interface:

```cpp
IZoomVideoSDKCanvas::subscribeWithView(HWND)        // Canvas API
IZoomVideoSDKRawDataPipe::subscribe(delegate)       // Raw Data Pipe
```